A worksheet label such as "**Before Task 2 — sensemaking check:** Complete this sentence…" is the pattern that one of Anthropic's K-12 skills rules out, because it is a long bold inline label. The replacement has two parts: a brief heading standing alone on a line and describing the student's action, like "Observe the data first", and then the prompt itself set beneath as an ordinary paragraph. The teaching rationale stays out of the heading. This is how the `k12-lesson-differentiation` skill in the k12-teacher-skills repository has scaffold prompts presented to students.